Hotel front-desk staff keep retyping the same welcome notes, so Andrei wants his C# property-management tool to draft them. He has the package installed but doesn't know which types make up a request.

With the Anthropic C# SDK, a first Claude API call needs two namespaces, `Anthropic` and `Anthropic.Models.Messages`. Andrei creates an `AnthropicClient` and awaits `client.Messages.Create`, handing it a `MessageCreateParams` object:

```csharp
using Anthropic;
using Anthropic.Models.Messages;

var client = new AnthropicClient();

var message = await client.Messages.Create(new MessageCreateParams
{
    Model = Model.ClaudeOpus5_6,
    MaxTokens = 1000,
    Messages =
    [
        new UserMessageParam
        {
            Content = "Write a welcome note for guests arriving late at night.",
        },
    ],
});
```

`Model.ClaudeOpus5_6` selects the model, `MaxTokens` is set to 1000, and his prompt travels in the `Content` property of a `UserMessageParam` inside `Messages`.